**The `aud` claim in Claude Tag identity tokens**

The `aud` claim of a Claude Tag identity token, the short-lived token Claude presents to your OAuth 2.0 authorization server, is a JSON array containing one element. Your server should accept that exact audience value and nothing else; another address on the same host does not qualify. Copy the value into your verifier from the **Audience** row in the console rather than typing it.